# Worked example: delivering a changed `CLAUDE.md` mid-conversation without losing thinking

A coding harness pasted `CLAUDE.md` into its opening message. Other people edit that file, and the user would not expect Claude to trust it. The conversation is running, a new version has appeared, and `tools` holds one regular tool but no file reader. The team wants to keep Claude's `thinking` blocks, which stay valid only while the conversation before them is unchanged.

**Freeze.** The opening message and `system` are resent as last sent. Thinking produced since they last changed survives, at the price of the old text staying where Claude reads it as an instruction. Had they changed earlier, the request would also need `prefix_mismatch_behavior: "drop_block"`, which requires `adaptive` thinking.

**Add the reader.** An ordinary addition to `tools` is an edit. The harness appends the tool with `defer_loading: true` and announces it in a `tool_addition` block (beta `mid-conversation-tool-changes-2026-07-01`). The existing non-deferred tool makes this possible; with none, the team would move the text, delete all earlier thinking and add a regular tool in that request.

**Deliver.** After the next user message come an `assistant` message with a `tool_use` for the reader and, directly, a `user` message whose `tool_result` has the matching `tool_use_id`. Both stay, and each later version gets a new pair and `id`. Telling Claude to read the file itself also works.

**Send the betas.** Names match across platforms, though not every platform accepts every beta. The Claude API, Claude Platform on AWS, Microsoft Foundry, Google Cloud and `bedrock-mantle` endpoints use a header. One comma-separated line is needed because Google Cloud ignores all but one:

```
anthropic-beta: mid-conversation-tool-changes-2026-07-01,thinking-binding-controls-2026-08-01
```

Amazon Bedrock's InvokeModel API reads the body instead, one name per element:

```json
{
  "anthropic_beta": [
    "mid-conversation-tool-changes-2026-07-01",
    "thinking-binding-controls-2026-08-01"
  ]
}
```